`/v1/agents`, `/v1/sessions`, and `/v1/environments` are the endpoints to which the data handling status of Claude Managed Agents (beta) applies. That status has two parts. Managed Agents is not eligible for zero data retention (ZDR), except for self-hosted Managed Agents under Legacy ZDR, and it is not eligible for HIPAA.

```
/v1/agents
/v1/sessions
/v1/environments
```